Passing every check on your test server shows that your authorization server handles `idp_hint=claude`, but it switches nothing on for your connector's listing in Claude. The next stage of the beta for signing up from a connector is a test with the listing itself, followed by a request to Anthropic. Until both are done, your listing doesn't display the **Continue with Claude** dialog box.